A university researcher is building a dataset from free-text doctors' notes. For every value that lands in her table, she wants to see the exact passage it was taken from.

The `clinical-note-extract` skill in Anthropic's Claude for Healthcare plugin extracts structured data from clinical notes with span-level provenance. Provenance at the span level means that an extracted item is tied to the stretch of text in the note that it came from, which is the link she needs. The skill is listed for providers and researchers and lives at `skills/clinical-note-extract`. The README at the root of the anthropics/healthcare repository also lists null-safety among its features. Everything in the plugin is experimental, provided as-is for evaluation against test or sandbox systems, and not validated for clinical use.